Picture an agent in Claude Managed Agents (beta) whose dynamic workflows were disabled last month and are wanted again. An `agents.update()` to its `multiagent_20261001` block that sends only this for the member falls short:

```json
{"type": "enabled"}
```

Because `enabled` differs from the stored `disabled`, the member is replaced whole and nothing merges into it. The same holds for any member of the block whose `type` changes. The fix is to send the member's `predefined_agents` and `inline_agents` in the same update.